**Q: Effort isn't a thinking parameter, so varying `output_config.effort` per request should be harmless to prompt caching, right?**

That assumption will cost you cache hits. The Claude API treats a change to `output_config.effort` the same way it treats a change to the thinking parameters: the messages cache, which holds the conversation history, is invalidated. Toggling thinking on or off between requests does this on every model. On models that render the thinking configuration ahead of tools and system, those two caches are invalidated as well.

One edit is free. Explicitly setting the model's default effort is equivalent to omitting it, so writing the default into your requests has no caching cost. Pin thinking and effort per route rather than per request.